Fusion desktop with the document open is the requirement for generating CAD variants, because there is no server-side path for fetching the model. A customer working in Autodesk Fusion's web client, or one who has not opened Fusion, leaves the connector unable to function. When this happens, design-space-explore in Anthropic's Claude for Manufacturing plugin reports that variant generation is impossible and states the requirement to the user.